Writing the last branches of a reconciliation job for a sports-league app, a developer needs to handle a sign-off that disappeared without a removal event, plus anything unclassified.

The decision table in the Compliance API's daily Security posture check covers both with a Look into verdict.

Row 15 applies when the newest stored activity is `attested`, `changed`, or `renewed`, the entry's `attestation` is `null`, and no earlier row fits. The attestation was most likely cleared. Store a placeholder, which stands in for what one source lacks and is keyed on the control alone, and flag it for review once.

Row 17 catches any other combination of activity and entry, and it is flagged for review once. For both rows, the job acts only when the next run that reads the organization shows the same result.